Dmitri has added the right Maven dependencies to his Java chatbot and was about to write setup code that reads a list of tool servers and opens a connection to each. With Spring AI's client starter for the Model Context Protocol (MCP), settings in `application.yml` do that work. The Brave Search example uses these:

```yml
spring:
  ai:
    mcp:
      client:
        enabled: true
        name: brave-search-client
        version: 1.0.0
        type: SYNC
        request-timeout: 20s
        stdio:
          servers-configuration: classpath:/mcp-servers-config.json
        toolcallback:
          enabled: true
    anthropic:
      api-key: ${ANTHROPIC_API_KEY}
```

This block activates `spring-ai-starter-mcp-client`, which creates one or more `McpClient`s from the server configuration that `servers-configuration` points to. The client type is `SYNC`, the request timeout is `20s`, and the Anthropic key comes from `ANTHROPIC_API_KEY`. The resulting client uses MCP protocol version 2025-11-25 and cannot reach servers accepting only 2026-07-28.